Practice-wide settings and matter-specific facts come from two different files when Claude prepares an element chart. Role, work-product header, decision posture, document storage and case-theory scaffolding are read from the practice profile, `~/.claude/plugins/config/claude-for-legal/litigation-legal/CLAUDE.md`. Claims, defenses, side, jurisdiction, phase and theory are read from `matter.md` for the active matter. Loading both before charting is an instruction of the `/claim-chart` skill, part of the litigation-legal plugin in Anthropic's claude-for-legal repository on GitHub.